Imagine that Claude asks the user whether to deploy and ends its turn while a test run is still going as an async tool on the Claude Messages API. The tests finish, and the application sends their outcome in a `user` message. The person has approved nothing at this point, so an application that checks for approval before a risky tool call must not treat that message as consent. The rule covers any `user` message that delivers late results, meaning `tool_result` blocks for earlier running calls, after Claude ended its turn.